**My agent told me it couldn't launch another workflow because its tool call failed. What should I look for on my side to confirm why? (Claude Managed Agents, first week using it.)**

Check the session's events for a `workflow_run.error` and read its `error.type`. If the value is `max_workflow_runs_error`, the session already has as many open workflow runs as it's allowed, which is 10 by default. The server refused to start one more, and the agent's tool call got an error as a result.

A workflow run is one execution of a program the agent wrote to coordinate many agents (dynamic workflows, in beta). Idle runs count toward the limit, so a run that's doing nothing still holds a place until it ends. You can ask the agent to stop runs you no longer need.